**Q: I ran /init in Claude Code and got a CLAUDE.md. Since Claude wrote it, I figure it's finished and I can commit it as is. Right?**

Not yet. What `/init` generates is a starting point, and you should edit it down before the team relies on it. CLAUDE.md is the context file Claude reads at the start of each session, and the target is what a new joiner would need on their first day.

Keep three things:

- the build, test, and lint commands
- the conventions that matter
- the things Claude keeps getting wrong

Cut whatever a day-one joiner wouldn't need. After trimming, check the file into Git at the repo root.